**Getting figures from several platforms to add up to one argument**

Aiko's draft memo from Claude contains fundamentals from Daloopa and competitor data from S&P Global, but she wants the two sets tied together more tightly and a more polished Word file for her committee.

Two settings help with this. She can raise the effort level in Claude's model menu, which sits next to the send button. Alternatively, she can turn on thinking if her model has that toggle. Either step gives better synthesis when Claude combines data from multiple financial platforms, and it produces higher-quality document outputs. The adjustment is optional, and the memo workflow runs without it.

The workflow itself uses capabilities available to Claude Enterprise customers, and its financial data connectors may require subscriptions or licenses with the providers.